# What the Zoom Apps SDK Preflight Runbook Is For

The partner-built Zoom plugin in the anthropics/knowledge-work-plugins repository is a Claude plugin for planning, building and debugging Zoom integrations. Its `zoom-apps-sdk` skill contains a file called `RUNBOOK.md`, titled "Zoom Apps SDK 5-Minute Preflight Runbook". A developer is meant to work through it before starting deep debugging, since it catches common Zoom Apps integration failures quickly. The runbook describes its own status modestly: it is a recommended operational convention and not a required skill file. The standard entrypoint for an agent skill is `SKILL.md`, which also serves as a navigation convention for larger skill docs.

The opening checks concern how the app is registered and where it runs. In the Zoom Marketplace, the app type must be Zoom App. The developer also confirms the expected running context, meaning the Zoom client setting in which the app runs, such as `inMeeting`, `inMainClient` or `inWebinar`. The runbook warns that a context mismatch often looks like missing APIs.

Domains come next. The exact dev and prod domains the app uses have to be on the allowlist, and when the app panel is blank or refuses to load, the runbook names the domain allowlist as the first thing to check.

A closing guardrail asks whether the right SDK is in use at all. The Zoom Apps SDK is for apps that run inside Zoom client contexts. The Meeting SDK is for embedding Zoom meeting UI into your own website or app. Someone chasing "missing Zoom Apps APIs" in a standalone browser page is likely in the wrong SDK or runtime.